**Worked example: one MCP `inputRequests` map, two kinds of request**

Model Context Protocol (MCP) proposal SEP-2322 (Multi Round-Trip Requests, created 2026-02-03) introduced two string-keyed maps. `InputRequests` holds one or more server-initiated requests for the client, and `InputResponses` holds the client's answers. The proposal is Final and kept as a historical record, with the current specification authoritative.

In this example the server wants a GitHub username from the user (elicitation) and a model-generated message (sampling). It picks a key for each and puts both in one map:

```json5
"inputRequests": {
  "github_login": {
    "method": "elicitation/create",
    "params": {
      "mode": "form",
      "message": "Please provide your GitHub username",
      "requestedSchema": {
        "type": "object",
        "properties": { "name": { "type": "string" } },
        "required": ["name"]
      }
    }
  },
  "capital_of_france": {
    "method": "sampling/createMessage",
    "params": {
      "messages": [
        {
          "role": "user",
          "content": { "type": "text", "text": "What is the capital of France?" }
        }
      ],
      "modelPreferences": {
        "hints": [{ "name": "claude-3-sonnet" }],
        "intelligencePriority": 0.8,
        "speedPriority": 0.5
      },
      "systemPrompt": "You are a helpful assistant.",
      "maxTokens": 100
    }
  }
}
```

The client replies under the keys that the server assigned:

```json5
"inputResponses": {
  "github_login": {
    "action": "accept",
    "content": { "name": "octocat" }
  },
  "capital_of_france": {
    "role": "assistant",
    "content": { "type": "text", "text": "The capital of France is Paris." },
    "model": "claude-3-sonnet-20240307",
    "stopReason": "endTurn"
  }
}
```

The value under `"github_login"` is an `ElicitResult`. Its `action` is `"accept"`, and its `content` supplies the `name` string that `requestedSchema` marked as required. The value under `"capital_of_france"` is a `CreateMessageResult`, with `role`, `content`, `model` and `stopReason`. The two values have different shapes because they answer different methods, `elicitation/create` and `sampling/createMessage`. The shared key is what ties each response to its request.